The Amazon Location Service plugin in the Claude plugin marketplace includes reference documentation as part of its help with geospatial features. That documentation deals with three subjects: how to set up authentication, which patterns to use for SDK integration, and how to avoid common pitfalls. It supports the plugin's job of guiding developers as they integrate Amazon Location Service into their applications.